Tomás runs legal operations at a retailer and has to decide who should get a new employment law tool. His candidates are the staff attorneys, the HR people who support managers, and the head of the legal department.

All three groups are intended users of the Employment Counsel Plugin (`employment-legal`) in Anthropic's anthropics/claude-for-legal repository, and its README assigns each one different primary workflows.

Employment counsel use it for termination review, policy drafting and wage/hour analysis. HR business partners use it for hiring review, handbook questions and first-line wage/hour Q&A. The GC, or general counsel, has a different role: this person is the escalation recipient for high-risk terminations and RIFs (reductions in force).

Tomás can plan his rollout along those lines. Attorneys and HR partners work the day-to-day matters, and the general counsel receives the high-risk items that get escalated.